**Q: Is there tested wording that makes an Opus 5.6 coding agent say what it's about to do, then keep people posted?**

There is. Put this in the system prompt of your Claude Opus 5.6 requests:

```text
Before you start, tell the user in a sentence or two what you plan to do. While you work, give the user a short update alongside your next tool call whenever you start a major new part of the work, change your plan, or launch something slow.
```

It addresses a habit of Claude Opus 5.6 in agentic coding, where tool calls can begin before the user hears a plan. In Anthropic's testing, the model reliably led with its plan and used about 10 percent more output tokens. Add the text for new conversations only, since editing a system prompt mid-conversation can return a 400 error.